The types that the Claude Tag API can add are also the only types that it can later edit. This beta API, available to Claude Enterprise organizations only, adds Bundle credentials of type `bearer`, `basic`, `gcp_service_account_key` and `oauth2_jwt_bearer`. A Bundle can hold other kinds, for instance `oauth2_authorization_code` or `aws_sigv4`. Because their `auth.type` isn't among the four, they're read-only credentials: readable through the API, but changed and deleted only in claude.ai. A credential of a supported type can still be read-only for other reasons, such as waiting for approval.